# Code review: a setup script for Claude Code behind a gateway

A teammate submitted this script for a Linux machine whose Claude Code traffic passes through the company gateway, a relay between Claude Code and the API. The machine runs v2.1.303, and requests were failing with `Extra inputs are not permitted`, naming `defer_loading`.

```bash
claude -p "Summarize pages 10 to 30 of report.pdf"
export CLAUDE_CODE_DISABLE_EXPERIMENTAL_BETAS=1
```

**Comment 1: the variable comes too late.** `CLAUDE_CODE_DISABLE_EXPERIMENTAL_BETAS=1` has to be in the environment before Claude Code launches. If the line stays, move it above the `claude` call.

**Comment 2: that variable is the fallback.** Look at the gateway as well. `defer_loading` belongs to tool search and is beta-only, like `context_management`. Claude Code sends such fields together with an `anthropic-beta` header that enables them. A gateway that keeps the body and loses the header produces this error, and so does one that hands an Anthropic-format body to an upstream with another schema. If ours drops the header, configure it to forward `anthropic-beta`.

**Comment 3: update Claude Code.** Starting with v2.1.305, a rejection that names `defer_loading` or `tool_reference` makes Claude Code resend the request once without tool search fields. Our v2.1.303 install predates that.

**Comment 4: a dependency is missing.** The prompt asks for a page range, and Claude Code's Read tool uses `pdftoppm` to render page-range reads. Without it, the read can fail with `pdftoppm is not installed`. Install poppler-utils here. `brew install poppler` is the Homebrew equivalent, and other platforms need a poppler build that puts `pdftoppm` on the `PATH`.

Suggested revision:

```bash
apt-get install poppler-utils
claude update
# Fallback only:
# export CLAUDE_CODE_DISABLE_EXPERIMENTAL_BETAS=1
claude -p "Summarize pages 10 to 30 of report.pdf"
```